**Q: My crypto tax numbers look off. One coin shows a balance below zero and some trades have no price at all. Can the Summ connector help me sort out that kind of mess?**

Yes. Problems like these are called reconciliation issues, and the Summ connector on the Claude marketplace lets your AI assistant find them and work through them in your Summ account. The listing names three examples: missing purchase history, negative balances and unpriced transactions. Your below-zero coin is a negative balance, and your trades without a price are unpriced transactions. Once your account with Summ, the crypto tax reporting service, is connected, you can ask the assistant in plain language to find these issues.